Excess tool calls after a model upgrade often trace back to wording added to make an older model more thorough. Three steps address it. Delete over-prompting such as "If in doubt, use [tool]," since tools that once undertriggered now likely trigger when they should. Trade "Default to using [tool]" for "Use [tool] when it would enhance your understanding of the problem." Then, only if the behavior is still too aggressive, reduce the Claude API `effort` setting. The model this retuning is meant for is Claude Opus 4.6.